**Planning memo: one Opus-or-Sonnet extraction job, several clouds**

*Question.* Our document pipeline will call Claude with structured outputs, the feature that makes JSON responses and strict tool inputs follow a schema. Which platforms and models are candidates, and what does the feature keep?

*Platforms.* Structured outputs is stable, not beta, on each of these:

- Microsoft Foundry
- Claude Models on Google Cloud (Google managed)
- Claude Models on Google Cloud (Anthropic managed)
- Amazon Bedrock
- Amazon Bedrock (bedrock-runtime)
- Claude Platform on AWS
- the Claude API

*Models under consideration.* In the Sonnet family, support covers four models: `claude-sonnet-4-6`, `claude-sonnet-5`, `claude-sonnet-5-5` and `claude-sonnet-5-6`. The Opus family has seven. Four come from the 4 series (`claude-opus-4-5-20251101`, `claude-opus-4-6`, `claude-opus-4-7`, `claude-opus-4-8`), and three from the 5 series (`claude-opus-5`, `claude-opus-5-5`, `claude-opus-5-6`).

*What is kept.* The feature's eligibility for zero data retention (ZDR) is qualified, with restrictions that apply to Covered Models. The documents in our prompts and the JSON that Claude writes are not stored. The one cached item is the JSON schema, which stays for as long as 24 hours since it was last used. If the pipeline later adds tools marked `strict: true`, the same terms cover them, because strict tool use goes through the same grammar pipeline.

*Proposal.* Prototype on the Claude API with `claude-sonnet-5-6`, then compare its results with `claude-opus-5-6` before choosing a platform.